**`&lt;` and `&gt;` in third-party text for Claude (Python)**

`&lt;` and `&gt;` are the replacements for `<` and `>` that application code should make in third-party text before placing it in a tool result on the Claude API. The step is one of the practices that lower prompt injection risk with async tools, though it doesn't remove that risk.

```python
def escape_brackets(text: str) -> str:
    return text.replace("<", "&lt;").replace(">", "&gt;")
```

There is one exception. Skip the replacement for text that Claude must see exactly, such as source code that it edits.